**An unfamiliar quota in a survey tool**

A survey platform has Claude Sonnet 5.6 turn free-text answers into JSON. Every survey has its own questions, so each one sends its own JSON output schema, the definition of the structure that the reply must follow. On a day with many new surveys, Claude API calls return 429 although request and token volumes are modest.

A separate allowance explains it. On Claude Opus 5.6 and Claude Sonnet 5.6, an organization has a share of time for compiling JSON output schemas. Using it up produces the error code `schema_compilation_rate_limit_exceeded`. The status is 429 on the Claude API and 529 on Amazon Bedrock and Vertex AI.

The platform can retry later or send fewer different schemas. On Bedrock and Vertex AI, and with HIPAA readiness or a customer-managed encryption key, the error is more likely even with one schema, so send more slowly.